Polar Analytics is claimed by its maker, Polar, to eliminate the "different answer every time" problem. The method that Polar gives in the plugin's Claude marketplace listing is to apply three things that belong to the brand to every query: its business definitions, its exclusions and its attribution logic. Attribution logic means the brand's rules for assigning credit for results. The claim of eliminating the problem is Polar's own.